`client.beta.organization.rbac_roles.list()` is the Python SDK method for `GET /v1/organizations/rbac_roles`, which returns the custom roles of a Claude Enterprise organization through the Admin API. Each entry is an `rbac_role` object carrying `id`, `display_name`, `created_at` and `updated_at`. The call requires the `read:members` scope.

```python
client = anthropic.Anthropic()

for role in client.beta.organization.rbac_roles.list(limit=20):
    print(f"{role.id}: {role.display_name}")
```